**I asked Claude "What is quantum computing?" through the Anthropic API and got a good answer. Then I sent a second request saying "Write another sentence" and got something totally unrelated. Is this a bug?**

This is expected behavior. Your second request contained only "Write another sentence", and the Anthropic API treats each request as independent, with nothing stored from earlier ones. Claude had no memory of the quantum computing discussion and no way to know what "another sentence" should follow, so it wrote a sentence about something random. To fix it, send three messages in the second request: your original question as a user message, Claude's answer as an assistant message, and "Write another sentence" as a new user message.